Whether the cases carry `tags[0]`, their first tag, decides how to pick which ones to read carefully in an eval for a Claude API application. Tagged sets are sampled with stratification across that tag, and untagged sets are sampled uniformly at random. Either way, between 20 and 50 cases are drawn and put through the per-case quality checks, and a person looking over a few raw cases as well will spot issues that a checklist misses. This step is tier 2 of the case-set audit, the sample for a close read.